Before an investment club votes on a stock, its treasurer prepares a valuation memo. He needs to set the company's reported results against its share price, both today and in earlier years, and the members like to check his numbers line by line.

Fiscal.ai, a connector on the Claude marketplace, pairs these two kinds of data. Its listing says that Fiscal.ai's fundamental data, combined with historical and current market quotes, enables grounded, audit-ready equity research with "unmatched speed". Market quotes are prices, so the historical quotes serve his look backward and the current quotes serve today's comparison. The listing also says every figure is verifiable through direct links to the source filing, which gives the members something to check against. The phrases "audit-ready" and "unmatched speed" are the listing's own description of the product.